**Model pinning for Claude Code rollouts**

Model pinning means giving Claude Code version-specific model IDs through environment variables such as `ANTHROPIC_DEFAULT_OPUS_MODEL`. It lets you control when your users move to a new model. Pin versions before you roll out Claude Code on any of these platforms: Amazon Bedrock, Google Cloud's Agent Platform, Microsoft Foundry, Claude Platform on AWS, or Claude Models on Google Cloud (Anthropic managed).